A marketing analyst at a meal-kit company wants to know how many orders each region placed last month. She can phrase the question in English, but she has never written a database query, and she does not want to alter any records by accident. The data sits in MongoDB Atlas.

The MongoDB Atlas (Managed MCP) plugin for Claude includes a skill for this case, `mongodb-natural-language-querying`. It generates read-only MongoDB queries (`find`) or aggregation pipelines from natural language. As context it uses the schema of the collection and sample documents. The analyst signs in with her Atlas account and states her question in ordinary words. What the skill produces, according to its description, is a read-only `find` query or an aggregation pipeline. The plugin connects only to MongoDB Atlas clusters, through the Atlas Managed MCP Server.